A recipe app occasionally saves instructions that stop mid-sentence, somewhere around step four. The backend streams each recipe from the Claude API, appends the incoming text to a string, and stores whatever it holds when the loop exits.

The flaw is the assumption that every stream finishes. An interrupted stream may leave the application with incomplete content, so streaming code has to handle partial responses.

The stream's events give the developer a way to tell the cases apart. `message_stop` marks the message as complete and fires once, at the end. The app can set a flag when that event arrives and save the recipe as finished only if the flag is set. What to do otherwise is a product decision: this team discards the fragment and offers the cook a button to generate the recipe again.